**Shopping for oneself and shopping for someone else: how `search-discovery` compares them**

The `search-discovery` skill instructs the shopping agent in Anthropic's `anthropics/commerce-agents` repository. Whoever the item is for, its purpose stays the same: a described need becomes a few options and a recommendation, using as few turns as the request allows. The general rules hold in both cases too. The budget, recipient, dates, sizes, intended use and dealbreakers are drawn from the message and the supplied profile and then applied, and the results are meant to demonstrate this without the agent repeating the constraints to the customer.

An item for another person brings additional rules.

| Question | Any described need | Item for someone else |
|---|---|---|
| Which facts are gathered? | Budget, recipient, dates, sizes, intended use, dealbreakers | The recipient's age and interests, and the budget |
| Where do they come from? | The message and the profile | The request, the profile, or a recall result about this recipient |
| What mix of options is shown? | A few options and a recommendation | Where a spread helps: one dependable pick, one meant to delight, one that costs less |

A recall result is a saved fact retrieved for the agent. It counts only when it is about the recipient in question, and a fact saved about a different person does not transfer. When the request, the profile and recall all leave the recipient unidentified, the agent either asks the one question or shows a varied set and says that the person's tastes are unknown.

The dependable, delightful and cheaper trio is conditional. The skill calls for it "where a spread helps", and not for every gift request.